A startup selling automated chart generation for school reports is planning its launch budget. The founder expects about 2,000 hours of sandbox time in a busy month and needs to know what that part will cost.

The Claude API's code execution tool, which runs Claude's commands in a sandboxed container, comes with a monthly allowance. Every organization gets 1,550 free hours per month. Hours above that are billed at $0.05 USD per hour, per container.

For 2,000 container-hours, the first 1,550 are free and the remaining 450 cost $22.50. A month at 1,200 hours would carry no execution-time charge. Tokens are tracked separately and need their own estimate.

This time-based pricing applies to requests without `web_search_20260209` or `web_fetch_20260209` (or later). Including either of those tools removes the code execution charge for that request.